**Q: What were code migrations like at Spotify before they automated them?**

They were slow and repetitive. Niklas Gustavsson, Spotify's Chief Architect and VP of Engineering, described the period in an Office Hours conversation with Boris Cherny, creator of Claude Code. Before Spotify built fleet management, its infrastructure for applying changes across the entire code base, hundreds of teams carried out the same migration by hand over thousands of components. Each migration took "months and months and months" to complete, and Spotify could do maybe ten of them a year. At that pace, he said, the company was barely keeping up with the supported versions of its frameworks. Engineers felt it too: in internal surveys, migrations topped the list of things people were annoyed by.